In the options table of a measured latency search on a Claude API workload, the cell under `Result: seconds, quality, cost` is filled in a set order. First comes a ratio to the baseline (the current setup), shown with its interval. The baseline used is the one from the same pass, a pass being an interleaved run of several configurations over the same tasks with the baseline always among them. Quality comes after the ratio, followed by cost per task.